The structured outputs grammar cache holds the grammars that the Claude API compiles from JSON schemas. On Claude Mythos Preview and models with a version number of 5.5 or lower, caching is automatic, and a compiled grammar is kept for 24 hours from its last use. Subsequent requests that send the same schema run much faster because the grammar is already available.